**One question over a memo, a PDF report and a checklist**

Imagine a Claude Messages API request that carries a memo as plain text, a report as a PDF, and a checklist as custom content blocks, all with citations enabled. The answer may support one claim with a character range, the next with a page range, and a third with a block range. Each reference uses the format tied to its document: the memo's citations are `char_location`, the report's are `page_location`, and the checklist's are `content_block_location`.